Under a week is how long a single engineer at Anthropic needed to build a complete Salesforce application, including an org chart solution whose typical cost runs to hundreds of thousands annually. Anthropic gives this as an instance of months-long work shrinking to days on its Revenue Operations team, and the tool it credits for that compression is Claude Code.